**`spend limit unavailable` in Claude Code**

`spend limit unavailable` tells you that the Claude apps gateway you connect through couldn't read its spend records. The gateway blocked the Claude Code request without checking your spend cap, the limit its operator set for you. If the message keeps appearing, report it to your gateway operator.